Running scheduled agent sessions in a self-hosted environment rules out two resource types and changes how a third is attached. In Claude Managed Agents (beta), a self-hosted target can have memory stores, but the Claude Console deployment form does not currently list them for it, which leaves the API or SDK as the route. A cloud environment is a requirement for `file` and `github_repository`. These resources, along with vaults, are the optional attachments of a scheduled deployment.